**Can government teams use Claude Code yet, or is that still commercial only?**

Public sector teams can use it. On July 7, 2026, Anthropic announced that Claude Code and Claude Cowork were both available to public sector teams in Claude for Government Desktop. The release was labeled a public beta, and Anthropic's changelog entry lists Desktop as the surface where it applies. So the belief that Claude Code is limited to commercial customers is out of date as of that announcement: government users got it, together with Cowork, through Claude for Government Desktop, with the beta status attached to both products.